**Which ID ties together the Inference hooks requests that belong to the same document? I'd like to reuse the first verdict.**

No such link exists. A document attached in a chat or a project can produce two file frames (the upload-check requests sent to your AI security server), and nothing connects them. Each has its own `request_id` and needs its own verdict. Uploading the same file again creates another frame.

Two practices follow. Don't treat a count of frames as a count of files. Base each verdict only on what that frame holds, so the same file gets the same answer each time it arrives. File frames come from file checks, a beta feature of Inference hooks for Claude Enterprise organizations.